An engineering manager has developers working all day in Claude Code sessions on runners that the company hosts. She needs to tell them how much disruption to expect when a traffic gateway is added.

For the Claude Code self-hosted Agent Proxy, in public beta, the answer depends on the environment. A self-hosted environment that already has running runners needs them replaced twice: once before the first Agent Proxy key is issued, and again when the runners switch to the egress rule that limits their outbound traffic. Each replacement interrupts the sessions on those runners, and an interrupted session can lose unpushed work. She should plan two windows and have developers push before each one.

For a new self-hosted environment, the instruction is to start its runners after the proxy.